**So I've fired off a delete for a Managed Agents session on Amazon Bedrock. Do I just get an empty response, or does something come back telling me it worked?**

You get a confirmation object. Delete Session (Amazon Bedrock), the Claude API beta endpoint at `DELETE /anthropic/v1/sessions/{session_id}`, returns a `BetaManagedAgentsDeletedSession` object. Its purpose is to confirm that the session has been permanently deleted.

The object is small. It has a `type` of `"session_deleted"`, a `session_id` that identifies the session that was removed, and a deprecated `id` field. Read `session_id` when your code needs to know which session the confirmation refers to.